**The Claude for Government tenant setup wizard: an overview**

When an agency receives a new Claude for Government deployment, its tenant administrator has to prepare the tenant before the rest of the agency can use Claude. The tenant setup wizard guides that work. It covers five prerequisites: an email domain that has been verified, a connection to the agency's identity provider, one or more organizations, seats for an organization, and a routing rule that places people in that organization.

The administrator's first sign-in happens before single sign-on exists. In that period, access is limited to tenant administrators and Primary Owners, who ask the sign-in page to email them a link that works once.

Finding the wizard is straightforward. As long as required steps remain unfinished, the tenant admin pages show a **Resume setup** banner across the top, and the button in that banner opens the wizard. An administrator who arrives in some other view can use the links in the footer to get to the tenant view.

The wizard holds no separate configuration. Each of its steps changes the very settings found on the corresponding page of the full admin portal. The work does not have to be done in one sitting either, because **Continue later** exits the wizard from any step.

The opening Welcome step accepts no input. It summarizes what Anthropic has already set up for the tenant, and it deserves a careful read. If something is wrong, such as a typo in the tenant name, the administrator should contact Anthropic before proceeding, since the portal offers no way to change the tenant name.